**After I run a tool, which role does its output go under? I guessed there'd be a "tool" role, but the Cookbook evaluation code looks different.**

The Claude Cookbook "Tool evaluation" notebook (Python SDK, September 10, 2025) sends it under the `user` role, as a `tool_result` content block. First it picks the tool call out of Claude's reply, then it builds the message:

```python
tool_use = next(block for block in response.content if block.type == "tool_use")

{
    "role": "user",
    "content": [
        {
            "type": "tool_result",
            "tool_use_id": tool_use.id,
            "content": tool_result,
        }
    ],
}
```

The `tool_use_id` field carries the ID of the call being answered, and `tool_result` is the tool's output. Because of `next(...)`, the notebook takes only the first block whose type is `"tool_use"` from each response.